**Where the new tunnel token appears**

After a successful MCP tunnel token rotation on the Claude Admin API, the fresh value is read from the `tunnel_token` field of the 200 response. The example body also carries a `ttkn_`-prefixed `id` and a `type`:

```json
{
  "id": "ttkn_bb97000eaec162831399ca9b6684a4fdf5be49ace5683057b017aab5c87e19e0",
  "tunnel_token": "eyJhIjoiRVhBTVBMRSIsInQiOiJFWEFNUExFIiwicyI6IkVYQU1QTEUifQ==",
  "type": "tunnel_token"
}
```

This shape is a `BetaOrganizationTunnelToken` object, produced by `POST /v1/organizations/tunnels/{tunnel_id}/rotate_token`. That beta route is deprecated and set for removal after a migration window; `/v1/tunnels` on the Claude API supersedes it.